To let restaurant managers edit only their own part of Claude's standing guidance, a franchise developer fetched the merged text for each Slack channel and tried cutting it at blank lines. The pieces didn't match the levels.

The Claude Tag API (beta, Claude Enterprise organizations only) gives no boundaries to cut at. The source list for `instructions`, found in `sources`, tells whose text comes first. It doesn't say where one level's text ends.

The dependable way to get a single level's text is to read that level's stored values. The developer sends a `GET` for the channel with `include_inherited` at its default of `false`, and `settings` holds only the channel's own instructions. The same read on the workspace yields the workspace's text. The organization's Slack defaults are the exception: their instructions have to be looked up in claude.ai.